A group-chat recap app has trouble at both ends. Some users paste in years of messages, and Claude's recaps ramble on when five bullets would do. The developer's fix so far is a low output cap that cuts recaps mid-sentence.

Each end has its own Claude API lever. For unbounded user-supplied input, token counting serves as an ingestion gate: the app counts the pasted text's tokens before letting it in.

For long visible responses, three measures work together:

- Specify the output shape with an example, such as a sample five-bullet recap.
- Keep `max_tokens` as a backstop instead of the main control.
- Add a stop-sequence sentinel for early exits, for instance a marker that ends the response when a chat has nothing to recap.

Input and output token hygiene are free wins, lowering cost without lowering quality.